**Which file holds worktree preferences?**

An engineering manager, Tomás, wants everyone on his data-pipeline repository to get the same behavior when Claude Code makes a separate working copy. One contractor wants a different choice, and the IT group asks whether it can deploy one too.

Claude Code's `worktree` setting, which configures how git worktrees are created and managed, is accepted in all four settings files:

- User: `~/.claude/settings.json`
- Project: `.claude/settings.json`
- Local: `.claude/settings.local.json`
- Managed: the settings an organization deploys

Tomás can use the project file, the contractor can use the local or user file, and IT can use managed settings.

One sub-key is an exception. `worktree.location`, the folder where Claude Desktop SSH sessions create worktrees, has user scope only. It belongs in `~/.claude/settings.json` on the remote machine, so Tomás can't put it in the project file.